Memory-safe languages are Anthropic's preferred choice for new code, according to its article "Preparing your security program for AI-accelerated offense." Anthropic's reason is that a large share of severe vulnerabilities are memory-safety bugs that do not occur in Rust, Go, or managed runtimes. It notes that CISA, the NSA, and the NCSC have published useful roadmaps. Existing C/C++ code does not need to be rewritten, Anthropic says, but new C/C++ code should require a justification. It adds that AI-assisted rewrites are increasingly viable.